The `create` command of the Claude API's memory tool is how Claude saves a note. Claude's response ends with a `tool_use` block, which is its request to use a tool. The block's `name` is `memory`, and its `input` holds the `command`, the note's `path` and the `file_text` to save:

```json
{
  "type": "tool_use",
  "id": "toolu_01C4D5E6F7G8H9I0J1K2L3M4",
  "name": "memory",
  "input": {
    "command": "create",
    "path": "/memories/rules.md",
    "file_text": "Leave the payments folder alone. Another team owns it.\n"
  }
}
```

The block is only a request, so your code has to write the file.